Tight resources, business accountabilities, and the experience customers have all shape how a small company can collaborate with AI. Because these conditions create unique considerations, Anthropic took its "AI Fluency: Framework & Foundations" course as a base and tailored it for that context. The adapted version on Claude Academy is "AI Fluency for small businesses."